**Definition of done: our first Claude Managed Agents integration (Java)**

Claude Managed Agents (beta) is Anthropic's hosted surface for stateful agents. This checklist follows the Managed Agents material in the `claude-api` skill, the Agent Skill that supplies Claude with reference documentation for the Claude API. Java is among the languages that it covers.

**Before any code is written**
- [ ] The target platform supports Managed Agents. Support is not universal, and the skill's deployment constraints say which platforms have it.
- [ ] The new agent was set up through the skill's onboarding flow, which runs as an interview:

```text
/claude-api managed-agents-onboard
```

**Core tasks**

The skill's language-specific Managed Agents docs address four tasks. Our Java code implements each one:
- [ ] A persistent agent is created.
- [ ] Sessions are started.
- [ ] Events are streamed.
- [ ] Tool confirmations are handled.

**Client behavior**

A client that works in a demo still has harder cases to meet. The skill documents five client patterns, and a reviewer compares our code with every one of them:
- [ ] A dropped stream reconnects losslessly.
- [ ] The `processed_at` queued/processed gate is respected.
- [ ] Interrupts are handled.
- [ ] File mounts avoid the documented pitfalls.
- [ ] Credentials are handled as the skill describes.

**Sign-off**

The author notes, beside each box, where in the repository the behavior lives. The release notes for the integration state that Managed Agents is in beta.